**The behavioral layer in tres-erp-rule-suggestions**

The behavioral layer is the set of ERP rules that assign income and expense accounts in the tres-erp-rule-suggestions skill of the TRES Finance plugin. These rules are typically tag-based, carry no wallet conditions and apply across all wallets. A product DEPOSIT tag and a product REDEMPTION tag both point to a liability account, through different fields, while expense tags such as MARKETING point to an expense account:

```
tag=*PRODUCT* DEPOSIT → income_account=<liability account>
tag=*PRODUCT* REDEMPTION → expense_account=<liability account>
tag=MARKETING/etc. → expense_account=<expense account>
```